Deciding whether something on an MCP server should be a tool, a resource or a prompt is the subject of a lesson on Claude Academy. After that comparison, one lesson deals with putting a resource on the server and another deals with putting a prompt on it. All three belong to the course "Build an MCP server", which collects them in the part named "Choose what to expose".